**Just want to pull a PDF up on screen with Claude's PDF Viewer plugin. That's the /open command, yes?**

Yes, that is the one. The `/open` command in the PDF Viewer plugin for Claude opens a PDF in the interactive viewer, which is the live viewer the plugin provides for viewing, annotating and signing PDFs. The plugin has separate commands for other jobs: `/annotate` for collaborative markup, `/fill-form` for form fields and `/sign` for placing a signature or initials image.